**Gmail condition in oc-status**

The oc-status skill, part of the litigation-legal plugin in Anthropic's anthropics/claude-for-legal repository, makes Gmail output conditional. The Gmail MCP is a server integration that users configure in their own environment. Step 6 of the skill's instructions to Claude reads: "If Gmail MCP authenticated: create Gmail drafts. Else: markdown-only, note in summary." The status emails to outside counsel therefore exist as markdown files in either case, and the run summary records when Gmail drafts were not created.